# Comparison: product tools and collection tools in the Shopify plugin for Claude

The Shopify plugin, found in the Claude marketplace at claude.com/marketplace/plugins/shopify, is meant for building, managing and analyzing a Shopify store from Claude. Two groups of its tools mirror each other closely: five are named for products and five for collections.

| Verb in the name | Product tool | Collection tool |
|---|---|---|
| search | `search_products` | `search_collections` |
| get | `get-product` | `get-collection` |
| create | `create-product` | `create-collection` |
| update | `update-product` | `update-collection` |
| no counterpart | `bulk-update-product-status` | `add-to-collection` |

Four verbs appear on both sides. Search, get, create and update each have one product tool and one collection tool, and the paired names differ only in the noun.

The fifth tool in each group has no twin. Products alone have a bulk tool, `bulk-update-product-status`, while collections alone have `add-to-collection`.

Spelling follows the same pattern in both columns. The two search tools join their words with an underscore and use a plural noun, as in `search_products` and `search_collections`. The other eight names use hyphens and a singular noun, as in `create-product` and `update-collection`.

One more tool sits beside these ten: `upload-image`, the only tool in the plugin's list with "image" in its name.